`salesforce-fields.md` is a reference file of the `crm-autopilot` skill in Anthropic's small-business plugin, kept in the GitHub repository anthropics/knowledge-work-plugins at `small-business/skills/crm-autopilot/reference/salesforce-fields.md`. It lists the Salesforce objects and fields that the skill reads and writes. Only the listed fields are in scope, and everything else in the org is left alone. Its names come from standard-object API names and from the Headless 360 tool contract that Salesforce published. When the Headless 360 `discover` tool returns an operation name, that name takes precedence over the file.